On Claude Platform, "compaction and preserved thinking" names a pairing of two things. Compaction has the API replace older messages with a summary block. Preserved thinking means the model checks earlier thinking blocks against the conversation that produced them. Used together, the thinking in turns kept after the API's summary can stay valid, provided certain conditions hold. The pairing is in beta, it is reached through the Messages API, and only select models offer it, with the list varying by platform.